A site reliability lead wants Claude Tag to have access to her team's monitoring tools during incidents. Her services report to both AWS and Google Cloud, and the company's Datadog account is on the AP1 site.

Presets for all of these arrived with Claude Code 2.1.275 (September 17, 2026). In Claude Tag admin settings, an access bundle's Credentials tab gained presets for Amazon CloudWatch, CloudWatch Logs, Amazon SNS, Google Cloud Monitoring and Cloud Logging. The release also added Datadog presets for four sites: US3, AP1, AP2 and US1-FED. She picks the AP1 preset along with the cloud ones she needs.

One restriction came with it. New Datadog connections became limited to Datadog's read and query API routes, so she should plan the new connection for looking things up in Datadog only.